**What can be changed on a Claude API Workspace?**

A Workspace's name, Console color, tags, data residency configuration, customer-managed encryption key, inference data privacy settings and attached user profile are all set through one request body. In that order, the matching parameters are `name`, `display_color`, `tags`, `data_residency`, `external_key_id`, `inference_data_privacy` and `user_profile_id`. Each is optional. They are the body parameters of Update Workspace, a method of the Claude API's beta organization API:

```
POST /v1/organizations/workspaces/{workspace_id}
```